**I keep getting a 404 from the Claude Code managed settings configuration endpoint. The path must be wrong or the endpoint removed, right?**

A `404` here doesn't have to mean a bad path. `GET /v1/organizations/claude_code/managed_settings/configuration` also answers `404` in two other situations: when the request is missing the beta header, and when the organization making the request isn't enabled for the beta. Start by making sure every request carries this header exactly:

```
anthropic-beta: ce-claude-code-managed-settings-2026-10-06
```

If the header is there and the `404` persists, look at whether your organization has been enabled for the beta. The Claude Code Managed Settings API is in beta and is limited to Claude Enterprise organizations.